**`apiKey: ''` on the PHP `Anthropic\Client`**

An empty `apiKey` argument counts as a passed credential in the Claude API PHP SDK release for API version `2026-10-21`. `Anthropic\Client` treats only `null` as "not passed" for its credential arguments `apiKey`, `authToken`, and `credentials`. Since the empty string is taken as the chosen credential, the client does not look for another one in the environment or in a profile on disk, and it sends no credential at all.

```php
// Sends no credential
$client = new Client(apiKey: '');
```